Sam runs platform operations for a game studio and is building an admin page. It should show the add-on catalogs known to the studio's Anthropic organization, open one, and save edits to it.

Plugin marketplaces in the Anthropic TypeScript SDK fit, under `client.organization.pluginMarketplaces`. `list({ ...params })` returns a `PluginMarketplacesPageCursor` from GET /v1/organizations/plugin_marketplaces. `retrieve` uses GET /v1/organizations/plugin_marketplaces/{marketplace_id}, `update` uses POST on that same path, and both return a `PluginMarketplace`.

```ts
await client.organization.pluginMarketplaces.list({ ...params });
await client.organization.pluginMarketplaces.retrieve(marketplaceID, { ...params });
await client.organization.pluginMarketplaces.update(marketplaceID, { ...params });
```

Sam should not plan "new" or "delete" buttons around this resource of the SDK client, since the SDK lists no create or delete method for plugin marketplaces.